**New admin here. Which setting controls how long claude.ai files and projects stay reachable through the Compliance API, and can users shorten it?**

Open claude.ai, go to **Organization settings**, and find the Data and privacy page (`https://claude.ai/admin-settings/data-privacy-controls`). Your organization's retention policy is set there, and it governs the chat, file, and project content from claude.ai that Anthropic's Compliance API makes accessible.

Users can affect the outcome for individual items. Content follows the organization's policy unless a user deletes it sooner, so a conversation or file that someone removes early isn't kept for the full policy period.